**Why does my root span never show an error status?**

*Q: I built an alert on `claude_code.interaction` spans with status `ERROR`, figuring a failed API call would mark the whole turn as failed. It has never fired, even on days with failures. What am I missing?*

That span can't trigger it. In Claude Code's tracing beta, only three span kinds set the OpenTelemetry status to `ERROR` when they record a failure: `llm_request` (a model request), `tool.execution` (a tool running), and `hook`. Every other span, including `claude_code.interaction`, `claude_code.tool`, and `claude_code.tool.blocked_on_user`, always ends with status `UNSET`. Point the alert at `claude_code.llm_request` and `claude_code.tool.execution` spans. `claude_code.hook` spans can report errors too, but they require detailed beta tracing.